The "All models" table in the Claude Platform documentation gives the context window and the output limit for each Claude model. It is the place to confirm capacity, because window size depends on the model. The maximum is 1M tokens, which is what most Claude models offer, while some others have a 200k-token window. The context window holds the conversation history plus the new output that Claude generates.